**Q: I've got messages arriving from Zoom's RTMS socket and I've parsed the JSON, but where do I find the transcript words, the chat text and who just joined?**

Each one sits under `message.data`. In the sample handler from the Zoom plugin for Claude (anthropics/knowledge-work-plugins), which processes messages from RTMS, Zoom's real-time media WebSocket, transcript text is in `message.data.text` and chat content is in `message.data.message`. The name of a joining or leaving participant is in `message.data.user_name`. Audio chunks are handed on whole, as `message.data`, for processing.

```javascript
switch (message.type) {
  case 'audio':
    processAudioChunk(message.data);
    break;
  case 'transcript':
    console.log(`📝 Transcript: ${message.data.text}`);
    break;
  case 'chat':
    console.log(`💬 Chat: ${message.data.message}`);
    break;
  case 'participant_joined':
    console.log(`👋 ${message.data.user_name} joined`);
    break;
  case 'participant_left':
    console.log(`👋 ${message.data.user_name} left`);
    break;
}
```

The sample leaves `processAudioChunk` as a stub for transcription or analysis.